A beekeeping cooperative's advice app hears from members in bursts: many questions in spring, silence through winter. The developer worries that a member returning in April will find that the agent has lost last year's discussion about their hives, and considers a monthly keep-alive message.

Conversation history needs no such upkeep in Claude Managed Agents (beta). A session keeps its conversation history until you delete the session, so the member's earlier messages and the agent's replies are still there. Keep the session ID, and send a `user.message` event when the member comes back. In Python, `client.beta.sessions.events.list(session.id)` retrieves the session's full event history.

The sandbox, where the agent's files and installed packages live, follows a different rule. Its state is preserved for only 30 days after the sandbox is created, and activity doesn't extend that window, so keep-alive messages wouldn't save those files either.